# Worked example: a 6-month liability cap

Suppose a contract caps liability at 6 months of fees and the organization's playbook (its record of standard negotiating positions) calls for 12 months. The `/review-contract` skill, part of the Legal plugin in Anthropic's knowledge-work-plugins repository, lists this as a YELLOW (Negotiate) deviation: below standard but negotiable. Its other YELLOW examples are unilateral indemnification for IP infringement when mutual is standard, auto-renewal with 60-day notice when 90 days is standard, and governing law in an acceptable but not preferred jurisdiction.

For a YELLOW item, Claude owes the reviewer three things: redline language restoring the standard position (here, 12 months), a fallback if the counterparty resists, and the business impact of accepting the term as-is versus negotiating it.

The proposed edit goes into this six-field format:

```
**Clause**: [Section reference and clause name]
**Current language**: "[exact quote from the contract]"
**Proposed redline**: "[specific alternative language with additions in bold and deletions struck through conceptually]"
**Rationale**: [1-2 sentences explaining why, suitable for external sharing]
**Priority**: [Must-have / Should-have / Nice-to-have]
**Fallback**: [Alternative position if primary redline is rejected]
```

A vague note to raise the cap would not meet the skill's standard, since the proposed redline has to be exact language that is ready to insert. It should also be firm on critical points yet commercially reasonable, because "overly aggressive redlines slow negotiations."

When the redlines are ranked, this issue matches "liability cap adjustments within range," which the skill places in Tier 2, Should-Haves (Strong Preferences). That tier holds issues that materially affect risk but leave negotiation room. It also covers indemnification scope and mutuality, termination flexibility, and audit and compliance rights.

The output is not legal advice and should be reviewed by qualified legal professionals before it is relied upon.